Which Claude models can keep working while a slow custom tool runs? In the Opus line they are `claude-opus-4-8`, `claude-opus-5`, `claude-opus-5-5` and `claude-opus-5-6`. Sonnet has `claude-sonnet-5`, `claude-sonnet-5-5` and `claude-sonnet-5-6`, and Haiku has `claude-haiku-5-5`. For Fable the IDs are `claude-fable-5`, `claude-fable-5-1` and `claude-fable-5-2`, and for Mythos `claude-mythos-5`, `claude-mythos-5-1` and `claude-mythos-5-2`. These are Claude Opus 4.8 and the newer models, and the Messages API feature that they support is called async tools.